**Did Anthropic's rebuilt test selection service actually fix the backlog, or just shrink it?**

According to Sachin Malhotra's September 14, 2026 article on scaling test impact analysis at Anthropic, the backlog went flat. Test impact analysis, also called test selection, decides which tests run on each change, and it depends on a "listener" that records results from CI runs. Malhotra tracked the hourly maximum of queued, unprocessed job-result events. Under the old design, a backlog built up on most days and grew week over week. After the cutover to the redesigned service and a period of tuning, that hourly maximum stayed flat.